Marisol runs a small ceramics studio and announces each new glaze series on several networks. She logs in to one site after another to paste nearly the same text, and she would rather line the posts up from the Claude conversation where she already works on her wording.

JuzPost - Social Media Scheduler, a plugin listed in the Claude marketplace, covers this job. It lets users schedule and publish posts from Claude to eleven platforms: YouTube, Instagram, Facebook, TikTok, X, LinkedIn, Pinterest, Bluesky, Threads, Tumblr and WordPress. Marisol's usual outlets, Instagram, Pinterest and her WordPress blog, are all on that list. To get it, she opens the listing at claude.com/marketplace/plugins/juzpost-social-media-scheduler and uses its "Add to Claude" link, which opens in a new tab.